**Q: I asked for the morning report directly in Claude for Manufacturing, and our Operations Command Center dashboard didn't change. Is something broken?**

Nothing is broken. Run alone, the `daily-production-report` skill does not publish: it never creates or updates the Operations Command Center dashboard and never writes a day record, the stored history for a production day. Only the `morning-plant-pulse` skill does those things. A standalone run returns its page in the conversation, ends with the placement line "save it over yesterday's", and never says the dashboard was updated. The skill's stated reason is that two dashboards showing the same numbers is how a meeting ends up arguing about which is right.